The growth-pulse skill in Anthropic's Small Business plugin carries a warning about deal value, the amount attached to a deal in a CRM such as HubSpot. That value is a forecast, not revenue. The skill's instruction to Claude reads: "Never present weighted pipeline as money earned." For realized revenue, the number that ties to the books, the skill points to QuickBooks rather than to CRM deals.